**Pull criteria in the claude-for-legal internal-investigation skill**

The internal-investigation skill, part of the employment-legal plugin in Anthropic's claude-for-legal repository, tells Claude to run every document batch through seven documented "pull criteria", the tests that decide which documents get surfaced as potentially significant. Meeting any one criterion is enough. The seventh works differently: a document type mentioned in accounts but not yet seen is logged as an evidentiary gap instead of being surfaced. The skill says the criteria are "intentionally set to pull slightly aggressively", on the reasoning that a false positive is better than a missed significant item.